**I know I can pass version and beta headers when I delete a memory store through Amazon Bedrock, but I have no idea what values to put in them. What does a working example use?**

Anthropic's example for the beta Delete a Memory Store endpoint of the Claude API on Amazon Bedrock sets `anthropic-version` to `2026-10-21` and `anthropic-beta` to `managed-agents-2026-04-01`. In curl, those are these two flags:

```bash
-H 'anthropic-version: 2026-10-21' \
-H 'anthropic-beta: managed-agents-2026-04-01'
```

They go on a `DELETE` request to `/anthropic/v1/memory_stores/{memory_store_id}`. Both headers are optional on this endpoint. Whatever headers you send, a successful call removes the store for good, and its ID can't be taken by another store.